`promptSuggestions` is a boolean option in the TypeScript Agent SDK that enables prompt suggestions, and its default is `false`. With it set to `true`, Claude Code emits a `prompt_suggestion` message after a turn, carrying a prediction of the user's next prompt. Some turns produce no suggestion, for example while your account is close to or at its usage limit.

```typescript
import { query } from "@anthropic-ai/claude-agent-sdk";

for await (const message of query({
  prompt: "Add a login form",
  options: { promptSuggestions: true },
})) {
  console.log(message);
}
```